**The order of a first reply in `/claude-api latency-optimize`**

`/claude-api latency-optimize` is the workflow that shortens the wait in an application built on the Claude API. Its first reply follows a fixed order: findings, then questions, then any request for money.

Investigation happens first and depends on no answer from the developer. When something is unclear, the workflow states the default it is assuming and starts reading code, fetching documentation and profiling where the time goes. Spending is the one exception to proceeding on an assumption. Its default is always "nothing billed", so a run that costs API money waits for a yes.

Questions come after the findings, and there are few of them. Restrictions are gathered a single time, in one call to `AskUserQuestion`, a tool that presents multiple-choice questions. The call holds up to four questions, whose wording and options are fixed: whether cost per task can go up, how much quality can drop, which latency metric matters most, and which requests count (p50, p90 or p99). The first option of each is labelled "(Default)". Questions that the request already answers are left out.

Apart from restrictions, the reply carries either no decision or one. The count is of things the developer has to decide, not of numbered items, and the decision must be something that neither the request nor the repository settles. Which workload is meant is the occasional example.

The request to approve paid measurement is the final step. It follows the restriction answers, its price is computed from them, and it ends the turn. Placement matters for a practical reason: a spend request printed ahead of the `AskUserQuestion` call never gets a reply.